**Walkthrough: asking one factual question and getting one answer**

Not every use of the claude-api skill's latency workflow is a tuning project. Consider a developer who types:

```
/claude-api latency-optimize which limits apply if I stream my Claude API responses?
```

**Reading the request.** The question after the subcommand is the starting point, so the workflow does not reply by asking what the developer wants. A path, a target or a change to try would be handled the same way, and so would this question asked in plain words without the subcommand. The developer did not say which of two services was meant; the workflow chooses the likelier one, states that assumption and continues.

**Finding the fact.** Limits belong to the class of facts that can change, along with availability, parameters, headers and prices. The workflow therefore fetches a page during this session instead of answering from memory or from its own guide. Each lever, meaning a kind of change that may cut the wait, points to its row in the skill's list of live sources. If the fetched page contradicts the guide, the page is believed.

**Leaving the code alone.** A question gives no permission to edit, and the same is true of a bare subcommand, a request for links or "change nothing". If a code change looks relevant, the workflow describes the diff and offers it. A follow-up such as "make it faster" would allow uncommitted working-tree edits, although spending and committing would each still need a yes.

**Replying.** The workflow exists to cut time per completed task, and it delivers either a shorter wait the user can trust or a direct answer. Here the direct answer is the deliverable, not an essay on latency.